Before a steering meeting, a regulatory affairs specialist needs one table that lays out the whole study at a glance, and he wants to check that nothing standard is missing. The clinical-trial-protocol skill in Anthropic's anthropics/healthcare repository tells Claude to build that overview as the Synopsis, Section 1.1 of the protocol. It is a two-column table, headed Field and Content, with 12 rows in this order: Title, Short Title, Protocol Version and Date, Study Description, Objectives, Endpoints, Study Population, Phase, Description of Sites, Description of Study Intervention(s), Study Duration and Participant Duration. The length target is 50 lines. He can run down those 12 fields as a checklist when he reviews the generated draft.